The choose-zoom-approach skill in the partner-built Zoom plugin for Claude maps problem types to primary Zoom surfaces, meaning the Zoom integration options a project is built on. Phone workflows go to the Phone surface (`phone`). Contact Center or Virtual Agent flows share one entry in the framework and go to either the Contact Center surface (`contact-center`) or the Virtual Agent surface (`virtual-agent`).